For a tumor sample matched with a normal sample, the documented way to find somatic variants runs two callers and one annotator:

```bash
nextflow run nf-core/sarek -r 3.7.1 -profile docker \
    --input samplesheet.csv --outdir results --genome GRCh38 \
    --tools mutect2,strelka,snpeff
```

Here GATK Mutect2 and Strelka2 do the calling, while `snpeff` supplies functional annotation. Input comes from `samplesheet.csv`, output goes to `results`, and the genome is GRCh38. This is the tumor-normal command that Anthropic's Bio-Research plugin records for nf-core/sarek, release 3.7.1.